While trying out an agent-building tool from GitHub, Tomasz, a freelance developer, spots wording he would like to improve. He starts drafting a pull request and wonders how soon someone will review it.

The repository is anthropics/launch-your-agent, which holds a Claude Code skill for building agents on Claude Managed Agents. Its README answers him near the top: "Reference implementation. Not maintained and not accepting contributions." A pull request therefore has no route in, since contributions are not accepted, and he should not plan around future fixes, since the repository is not maintained. The README also states the license, Apache 2.0, and its header carries the line `SPDX-License-Identifier: Apache-2.0`. Tomasz should treat the code as a reference implementation under that license.